**Q: I added `"async": true` to my Claude Code hook and now its `permissionDecision` output is ignored. Bug?**

No, that is how async hooks are designed. Setting `"async": true` on a command hook runs it in the background while Claude carries on, and such a hook can't block or control Claude's behavior. Response fields like `decision`, `permissionDecision`, and `continue` have no effect, because the action they would have controlled has already completed.

If the hook has to make a decision that takes effect, remove `"async": true`; on most events a regular hook blocks Claude until it completes. Async mode suits long-running jobs like test suites or deployments, where the hook reports back through `additionalContext` or `systemMessage` instead.